**What a preserved-thinking capture set covers**

A capture set is the group of recorded Claude API conversations used to diagnose preserved thinking, the check on models such as Claude Fable 5.2 and Claude Sonnet 5.5 that requires the history before a `thinking` block to match what produced it. Where the product has these cases, the set should include three particular conversations:

- one long enough to trigger compaction or truncation,
- one that connects a plugin or tool mid-session,
- one resumed from storage or after a restart.